A freelance developer's Linux bot for a property agent's virtual viewings sends a "tour starting" message immediately after joining. The clients' apps never see it.

The troubleshooting notes in the Zoom plugin's Linux command-channel example (anthropics/knowledge-work-plugins) list this symptom as "Commands Not Received" and give one cause: the channel is not connected yet. The command channel is the Zoom Video SDK feature for custom messages between participants in a session. It connects automatically after `joinSession()`, and the SDK reports readiness through a delegate callback. The fix is to wait for `onCommandChannelConnectResult(true)` before sending:

```cpp
void onCommandChannelConnectResult(bool isSuccess) override {
    if (isSuccess) {
        // NOW safe to send commands
    }
}
```

The developer moves the "tour starting" send from the code right after the join into the `if (isSuccess)` block.